**New to this: what are the onboarding steps, mine and the customer's, before I can bill them through Linked billing?**

Linked billing is a beta feature of Claude Platform OAuth, and setting up one customer takes work on both sides. Your part is to create a user profile, which is a record in your own Claude organization representing that customer. On their side, a person at the customer clicks the "Link your Claude organization" button in your product and approves your app on Claude's approval page. That person must hold the Admin or Billing role in the customer's Claude organization. While approving, they can also set a monthly spend cap for your app.